A data engineer began debugging a pipeline with Claude Code in her terminal in the morning. After lunch she would rather work in the desktop app, so she has been pasting a summary of the earlier conversation into a new session and losing detail each time.

The `/resume` command in Claude Desktop's Code tab removes that step. It arrived in Claude Desktop v1.40609.0 on 2026-08-27. She types:

```
/resume
```

The command lets her search the Claude Code sessions that were started from the terminal on this computer, pick one, and continue it in the app on the same transcript, so the earlier exchange carries over without a summary. The search covers sessions from the same computer, so she needs to run the app on the machine where the terminal session began.